`max_retries` sets how many times the Anthropic Ruby SDK retries a failed Claude API request, and its default is 2. Passed to `Anthropic::Client.new`, it configures the default for all requests, and a value of 0 disables retries. Placed inside `request_options`, it applies to one call.

```ruby
anthropic = Anthropic::Client.new(
  max_retries: 0 # default is 2
)

anthropic.messages.create(
  max_tokens: 1024,
  messages: [{role: "user", content: "Hello, Claude"}],
  model: :"claude-opus-5-6",
  request_options: {max_retries: 5}
)
```